Staff at an architecture firm keep asking their IT administrator when their apps will start opening inside Claude. She wants to know whether she has to approve each app again, and whether the limits she knows how to set still apply.

Anthropic addressed admins in its November 10, 2026 announcement of expanded interactive connectors, which let a supporting tool open beside a Claude conversation. If an organization already allows all of a connector's tools, that connector's new features appear as they roll out. Admins can restrict a connector's tools the same way they did before the update.

For each connector whose tools the firm already allows in full, the administrator can expect the new features to arrive with the rollout. Where she wants a connector limited, she restricts its tools by the method she already uses.